**Q: Some of my old exam PDFs show who wrote them and some don't. I gather the law-student plugin's exam-forecast skill won't make me type in my professor's name. Is that true?**

Yes, that's true. The exam-forecast skill in the claude-for-legal law-student plugin tells Claude not to ask the user to type in the professor's name and to use what is in the materials instead. If you volunteer the name in conversation, that is fine, but Claude is told not to prompt for it. When uploaded exams carry a professor's name, the skill uses it to match patterns, since same-professor exams are the highest-signal input. Where no name appears, it matches on subject and structure.